Each week's chart for a chemistry homework helper built on Claude ends a hair higher than the one before, and its developer is drafting yet another prompt addition. The intervals around those scores, though, all overlap.

For `/claude-api hillclimb`, that picture signals a probable plateau. If several rounds in a row leave the score inside the noise, with point estimates drifting and intervals overlapping, the apparent climb is not evidence of progress. Another content edit should wait. The next round goes to categorizing: a fresh analyzer subagent reads the remaining train-split failures and buckets them by root cause. Buckets include an artifact gap (the model lacked a needed fact), grader disagreement (a correct-looking answer marked wrong) and harness or infrastructure trouble such as timeouts. Failures that come from the grader or harness cannot be moved by more prompt text.